Tidying up seemed harmless: a developer at an aquarium wanted to wipe old per-channel overrides so that Claude's Slack configuration would be easier to read. A reviewer flagged this Python call before it ran:

```python
client = anthropic.Anthropic()

channel = client.beta.organization.claude_tag.slack_channels.update(
    "slch_011CZkZmRt4vNq8sHbYw2KdX",
    settings={"enabled": None},
)
```

In the Claude Tag API, a beta for Claude Enterprise organizations, `null` (`None` in Python) makes a channel or workspace inherit the setting again. It doesn't mean "off". If the channel stored `false`, removing it can turn Claude on there.

The guest policy, which sets what Claude does while a Slack guest is present, carries a similar risk. Clearing a policy of `restrict` can let Claude answer with a guest in the channel. The developer should check what each channel would inherit before clearing either value.